An outage that is still under way carries a null duration, not zero, when a breakdown diagnosis reaches the morning production report. Two more contract terms apply: a safety flag opens with its `safety_reason`, and an advisory cause is shown as proposed rather than established, next to its `technician_step` (for example "proposed; technician step skipped"). Under that contract, records from `breakdown-diagnosis` go untransformed into both the downtime log and the exceptions of `daily-production-report`, a skill in Anthropic's Claude for Manufacturing plugin.